**Q: As an Owner, I keep repeating the same guidance to Claude Tag in every thread. Can I make it stick across a whole workspace?**

Yes, with Custom instructions in the Claude Tag admin settings at `claude.ai/admin-settings/claude-tag`. They are standing guidance that Claude reads in every session on a scope, where a scope is a channel, a workspace, or the whole organization.

Set them on the workspace's page, found on the Channels tab under Claude's access. A scope without its own setting inherits from its parent, and a channel's setting overrides its workspace's, so two channels can still end up running with different instructions. Guidance such as a preferred reply format is then read at each session without anyone retyping it.